**Q: My vendor agreement says nothing about limiting liability. What cap does the contract-review skill in Anthropic's Small Business plugin suggest, and is there wording I could propose?**

According to the skill's gotchas file, a contract with no limitation-of-liability clause leaves your exposure uncapped under default law. The file describes standard practice as capping liability at the fees paid in the prior 12 months. Its suggested wording is:

"Each party's total liability shall not exceed the fees paid or payable in the 12 months preceding the claim."

That sentence applies to both parties and counts fees payable as well as fees already paid. The plugin's README states that the plugin does not provide legal advice and that you, and where appropriate a qualified professional, should review outputs before use.